**Seven components shown in one Claude marketplace listing**

Seven named components are shown under "What's included" in a Claude marketplace listing for corporate legal work. For deal work there are closing-checklist, deal-team-summary, dataroom-watcher and ai-tool-handoff. For meetings there is board-minutes. For the initial interview and later changes to the practice profile there are cold-start-interview and customize. The plugin whose listing shows all seven is Corporate Legal.